**Reading a parent record's field in a Salesforce query**

To pull a parent's name into a SOQL result, the lookup field is rewritten as a path. The rewrite depends on whether the lookup is standard or custom:

```
AccountId  → Account.Name       (standard lookup: drop the Id suffix)
Parent__c  → Parent__r.Name     (custom lookup: __c becomes __r)
```

Such a path may climb as many as 5 levels. The salesforce plugin in Anthropic's claude-tag-plugins repository, which connects @claude to Salesforce, documents this notation under the name parent relationships, also called dot paths.